OAuth is the sign-in method, and a remote Model Context Protocol (MCP) server is the form of delivery, for the contract deadline reader listed at claude.com/marketplace/plugins/prism-mcp. These two details describe how an AI agent connects to it and how a user authenticates. The plugin in question is Revalidata Contracts, whose server offers eight tools, among them `prism_review_contract` and `prism_upcoming_deadlines`.